**Q: I've set `ALL_PROXY` on my machines for years and expected Claude Code to fetch my organization's settings through it. Now there's a message about it. Is my proxy value malformed?**

The value isn't what the message is about. Claude Code doesn't use the `ALL_PROXY` variable when it loads an organization's settings, and it states that directly:

```
Claude Code does not use ALL_PROXY to load your organization's settings
```

This is part of how Claude Code fetches and caches those settings. The statement is specific to loading your organization's settings, so don't rely on `ALL_PROXY` for that fetch.